**I put `*.storage.googleapis.com` in the allowed hosts for our Claude Tag Google Cloud connection, figuring it would cover `storage.googleapis.com` too. Does it? If not, do I have to redo the whole connection?**

It doesn't. In **Allowed Google hosts**, a wildcard as the leftmost label matches any subdomain but not the name itself. To cover both the bare host and its subdomains, list both:

```text
storage.googleapis.com
*.storage.googleapis.com
```

There's no need to reconnect. The list can be changed later in the **Edit connection** dialog, which you open from the connection's row on the **Claude's connectors** tab. Any host you add must still be `googleapis.com`, a subdomain of it, or a subdomain of `clients6.google.com`.